**Q: Since the advice for Claude Code plugin skills is to stay lean, I've been trimming my reference files to under 1,500 words each. That's required, right?**

No, reference files are allowed to be long. The skill-development skill in Anthropic's plugin-dev plugin says each file in a skill's references/ directory can be large, at 2,000-5,000+ words. The 1,500-2,000 word ideal applies to SKILL.md, the main file that is always loaded when the skill triggers, whereas references/ is loaded as needed. The guide says to move these into references/: detailed patterns and advanced techniques, comprehensive API documentation, migration guides, edge cases and troubleshooting, and extensive examples and walkthroughs.